Once the planning phase of a task is over, a Messages API application may want the executor model to finish alone while past guidance from the advisor model stays in the history. The beta advisor tool allows this: leave it out of `tools`, and the old `advisor_tool_result` blocks are retained while new consultations are impossible in that request. Confirm first that no advisor call awaits its result. Histories with thinking blocks are an exception that can draw a 400 error. The header that lets the API accept the result blocks, and only those, remains required: `advisor-tool-2026-03-01`.